**Style guide for prompt text that steers Claude Opus 4.8**

These rules cover the instructions we add to Claude API prompts when Claude Opus 4.8 needs adjusting.

**Show the concision you want.** If the product depends on a particular output style or length, the prompt might need tuning. A general instruction for shorter output:

```text
Provide concise, focused responses. Skip non-essential context, and keep examples minimal.
```

For one recurring habit, such as over-explaining, write an extra instruction aimed at it. Samples of appropriately brief communication tend to work better on Claude Opus 4.8 than bad samples or lists of prohibitions.

**Explain each neglected tool.** To get more tool calls, spell out when and how a tool should be used. If web search tools sit idle, describe clearly why the model should search and how. Raising the effort parameter, which trades token spend for intelligence, is the other lever.

**Rein in thinking, then measure.** With adaptive thinking enabled through `thinking: {type: "adaptive"}`, a large or complex system prompt can lead Claude Opus 4.8 to think more often than wanted. This text steers it:

```text
Thinking adds latency and should only be used when it will meaningfully improve answer quality — typically for problems that require multistep reasoning. When in doubt, respond directly.
```

Check the effect on performance after adding it.

**Leave depth to effort.** Shallow reasoning on complex problems calls for `high` or `xhigh` effort instead of more prose. The exception is a workload that latency pins to `low`, where this line is appropriate:

```text
This task involves multistep reasoning. Think carefully through the problem before responding.
```